A museum's exhibit-planning tool has a debug viewer that sorts each Claude API response into two panes, one for reasoning and one for the answer. Its author assumed that reasoning always arrives in a single form, so the viewer labels anything else "unknown" and raises an alert.

That assumption is too narrow. With thinking, the feature that lets Claude reason through a problem before it answers, a response can hold two kinds of reasoning block: the thinking block and the redacted thinking block. The viewer should recognize both as reasoning and keep them apart from the answer text.

Neither pane is a good measure of the bill. `usage.output_tokens` is the billed number and includes the full thinking, so it doesn't match the visible text. For the share that went to thinking, the viewer can read `usage.output_tokens_details.thinking_tokens`.